Autofix Bot is a plugin in the Claude marketplace, and its maker is DeepSource Corp. The listing sits at claude.com/marketplace/plugins/autofix-bot, where the plugin is described as a code review agent, meaning a tool that examines code for problems. Alongside the maker's name, the listing page offers a link to view the plugin's source.